**How much configuration does cross-session recall need?**

Carrying project notes from one agent session into the next takes a single object in the request. You supply a type and a fixed name, and you skip the input schema altogether, since this is an Anthropic-provided tool. The feature is the Claude API memory tool, for Claude 4 and later models, and its name field accepts only `memory`. Your application still has to run the file operations that Claude requests. In the Python SDK:

```python
message = client.messages.create(
    model="claude-opus-5-6",
    max_tokens=2048,
    messages=[{"role": "user", "content": "Continue the project from the last session."}],
    tools=[{"type": "memory_20250818", "name": "memory"}],
)
```